The Claude GitHub App gives Claude Code cloud sessions access to private repositories when GitHub was connected in the browser. Install it on each GitHub account or organization that owns a private repository you want to work in. For an organization, a GitHub organization owner may need to approve the installation. Public repositories don't need the app, since a session can clone any of them. If claude.ai/code asks you to install it and you'd rather wait, click **Skip**.